**A production crash during an on-call shift**

Noor is on call for an online course platform when an alert arrives from code she has never touched. She has the error text and needs to know which code is responsible.

Claude Code, a coding agent that reads the repository, maps errors back to code. Noor pastes the stack trace with her question:

```
> getting this in production:
TypeError: Cannot read properties of undefined (reading 'sessionId')
    at validateSession (src/auth/session.ts:47)
    at middleware (src/auth/middleware.ts:12)
what's going on?
```

Claude Code reads the files referenced in the trace, explains what is undefined and why, and proposes a fix. Some failures leave no clean stack trace. In that case Noor pastes whatever log output is available, and Claude Code reconstructs the failure from context.